# In-meeting events and the Zoom Meeting SDK

An integration that "listens to Zoom" may be listening to any of several event systems. The event-subscription guide in the partner-built Zoom plugin for Claude (anthropics/knowledge-work-plugins) treats the belief that all events are the same as a misconception. Its position is that each system provides its own event types, and that a developer should select the system that matches the use case.

The Meeting SDK illustrates the point. It is the client-side option, and the guide describes its scope as meeting-specific: the application hears events only for the meeting it has joined. Latency is rated very low and setup complexity low, and the recommended uses are in-meeting UI and participant views. The events it provides are onUserJoin, onActiveSpeaker, onUserUpdate and onReceiveChatMsg.

Building a custom meeting UI takes two plugin skills in sequence, written as `zoom-rest-api` → `zoom-meeting-sdk`. The application first gets the meeting details, next joins the meeting, and finally listens to SDK events. A participant view, for instance, would follow those three steps and then update itself as SDK events arrive.

RTMS, the other meeting-specific system in the guide, supplies something different. Its output is real-time media, made up of participant events plus audio/video streams and transcripts. A project that has to process what was said or shown in the meeting is looking for the RTMS event types, while a project that keeps an interface in step with the joined meeting is looking for the four SDK events named above.